**Keeping abandoned subscriptions from piling up**

Marek maintains a remote MCP server for a GitHub integration. He worries about clients that register a callback address and then vanish, leaving him sending notifications to nobody, and he's considering a nightly cleanup script.

The MCP Events extension (SEP-3415, created 2026-10-05, status Final) builds this cleanup into webhook subscriptions by scoping each one to a TTL (time to live). The client suggests a lifetime with `ttlMs` in `events/subscribe`, the server grants one in `refreshBefore`, and the subscription expires if the client stops refreshing before the granted expiry.

The TTL is Marek's resource-control knob. With short grants, subscriptions are in-memory soft state, and expiry removes the abandoned ones. With long or no-expiry grants, the burden of durability and cleanup moves onto his server. To skip the cleanup script, he grants short TTLs.